**Reporting an organization's Messages API usage over time**

An organization that wants to see its Messages API usage grouped into time buckets can request that report from the Claude API. The request is an HTTP GET to this path:

```
GET /v1/organizations/usage_report/messages
```

Its name in the beta organization API reference is Get Messages Usage Report, listed under Usage Report. Note the status tag: the description of this endpoint begins with "[Legacy]".